**Our Claude API usage report shows a huge `uncached_input_tokens` number. Can I count all of it as money that prompt caching will recover?**

No. That field tells you how much input was not served from the cache, not how much could have been. Payload that is unique to each request can never be cached, however you arrange the prompt. You need to combine the measured `uncached_input_tokens` with a read of your code that shows which parts of the input are really shared between requests.

If most of your input turns out to be per-request payload, such as a different document on every call, the upper bound on caching savings is small. The same holds when the workload is already well cached, since little shared input remains to be repriced.